**`/plugin install` and plugin activation**

`/plugin install` was changed in Claude Code 2.1.221, released August 4, 2026, to refresh a stale marketplace catalog and retry before it reports that a plugin wasn't found. The same version changed plugins installed from `/plugin` to activate immediately when that is safe, instead of always requiring `/reload-plugins`.